**We've run stress tests based on past market events for years. Where would agents fit in, and do they replace that set?**

They add to it. In the stress-scenario use case in Anthropic's guide "The AI investment firm", agents propose new coherent scenarios and run each one through the firm's risk engine. They then explain which positions drive the P&L (profit and loss). The standard set, which replays past market events, stays in place: risk committees review the agent-designed scenarios next to it. A committee following this approach sees both the historical replays and the newly proposed scenarios, with an explanation of the positions behind the new results.